Claude for Financial Advisors is an Anthropic offering for advisory firms. It connects Claude to the tools that a firm already runs on and comes with ready-made workflows for four kinds of work: meeting prep, follow-ups, updates to the CRM (the firm's customer relationship management system) and compliance checks. Anthropic presents it in an on-demand webinar titled "Inside Claude for Financial Advisors."